The §10(b) / Rule 10b-5 template, which the claim-chart skill in Anthropic's litigation-legal plugin uses for securities fraud, includes two warnings in its jurisdiction caveat. First, PSLRA heightened pleading standards apply in federal court, so scienter must be pleaded with particularity giving rise to a strong inference. The template defines scienter as intent to deceive, manipulate or defraud, or at minimum recklessness. Second, class certification requires additional *Halliburton* / *Amgen* analysis.